**A 403 response when creating a federation rule**

When a request to create a federation rule on the Claude API comes back with HTTP status 403, the response body may carry a specific code that is worth checking. For the Create Federation Rule endpoint, `POST /v1/organizations/federation_rules`, the endpoint-specific code paired with status 403 is `sandbox_egress_restricted`. Look for that string in the body's `error.details.error_code` field. Federation rules are the organization-owned authorization rules that connect an external OIDC identity to a service account.